Listing and reading files in five folders is what your team must be able to do to review Safety Cases: `transcripts/`, `review-cases/`, `review-summaries/`, `review-notices/`, and `review-responses/`, all within your organization's folder. Read access should extend no further than these. Applying the setup file for Enterprise Frontier Safeguards (EFS, beta) customer-owned storage won't provide it, nor the access needed to respond. For a Google Cloud Storage bucket, add the grants on your own through Google Cloud IAM.